**Layerz plugin for Claude: Excel export keeps formulas, yes?**

Yes. According to its Claude marketplace listing, financial models built with the Layerz: Financial Models plugin are exported to standard Excel with live formulas, so the workbook contains working formulas and not only computed values. The same listing says that the models are versioned. Both points apply to what the plugin has an agent build and keep: budgets, forecasts, business plans and cash flow plans, held as live financial models of items, formulas, dependencies and scenarios.